An Observation posted without a `status`, or with one outside the valid set, should be rejected with HTTP 422 as `application/fhir+json`. The body is an OperationOutcome shaped `{"resourceType": "OperationOutcome", "issue": [{"severity": ..., "code": ..., "diagnostics": ...}]}`, which the `operationOutcome` helper below builds. Severity is "error" in both cases; the issue code is "required" for absence and "value" for a bad status.

```typescript
const VALID_OBS_STATUS = new Set(['registered', 'preliminary', 'final', 'amended',
  'corrected', 'cancelled', 'entered-in-error', 'unknown']);

app.post('/Observation', (req, res) => {
  if (!req.body.status) {
    return res.status(422).contentType('application/fhir+json')
      .json(operationOutcome('error', 'required', 'Observation.status is required'));
  }
  if (!VALID_OBS_STATUS.has(req.body.status)) {
    return res.status(422).contentType('application/fhir+json')
      .json(operationOutcome('error', 'value', `Invalid status '${req.body.status}'`));
  }
  // ... create resource
});
```

This TypeScript/Express handler, alongside a Python/FastAPI counterpart, comes from the fhir-developer-skill in Anthropic's anthropics/healthcare repository.